# Redeeming an ID-JAG without sending a client secret

In the MCP Inspector's enterprise-managed authorization, an enterprise IdP sign-in is exchanged for an ID-JAG, which the Inspector redeems at the resource authorization server. Client authentication for that redemption has three possible forms: `private_key_jwt` as defined in RFC 7523, a configured client secret, or none, which makes the client public. The first form takes priority and leaves the client secret out of the request. To get it, supply a private JWK or a PKCS#8 PEM, which the Inspector holds in its secret store, as the **Resource AS Client Private Key** (`oauth.clientPrivateKey`).